**Q: Some Claude API examples pass `content` as a plain string and others pass a list of objects. Which one is correct?**

Both are valid. In the Messages API (`POST /v1/messages`), each input message's `content` may be a single string or an array of content blocks, where every block has a specific `type`. The string form is shorthand for an array holding one block of type `"text"`. These two messages are equivalent:

```json
{"role": "user", "content": "Hello, Claude"}
```

```json
{"role": "user", "content": [{"type": "text", "text": "Hello, Claude"}]}
```

Since a string always stands for a single text block, use the array form when a message needs several blocks or another block type, such as `"image"`.